# Decision Guide: What Kind of Request Suits Claude Duet?

Claude Duet is a proactive agent. It can notice new work or updates and take a first step before you start a task, and it can keep work you have begun moving after you step away and close the app. Three questions help shape a request.

**Will you know when the work needs to start?**
A Claude chat requires you to know about a problem or opportunity before you ask for help, and it usually begins when you have time to ask. If the work should begin when something changes over time, ask Claude Duet, which can keep checking your connected apps and the web.

**How large is the request?**

| Size | Example |
|---|---|
| Task | "Write the webinar invite." |
| Routine | "Send me the sign-up count each morning." |
| Goal | "Help me get 200 webinar sign-ups by May 6. Draft a plan for the materials, promotion, and follow-up. Check the count each morning, and if it's low, work out what to try next." |

A request can grow along this path, from one ask to a routine to a long-standing goal.

**Are your current tasks the best route to the result?**
Once Claude Duet is helping with what you already do, read your to-do list as a whole and name its underlying goal. A newsletter, lead follow-ups and referral requests all serve to find new clients. You likely picked those tasks because you had the time and skills to finish them. AI has different strengths, so you can ask for different kinds of work: state the true goal and let Claude Duet work out the best way to reach it.